**Which MCP tunnel chart pods need `api.anthropic.com` in a default-deny egress cluster, apart from the tunnel pods? And how do I select them?**

Select them by the `app.kubernetes.io/component` label. The Claude Enterprise MCP tunnel Helm chart has two other kinds of pods, and under default-deny egress you write their rules yourself:

| Label value | Allow |
| --- | --- |
| `setup` | DNS, the Kubernetes API server, and either `api.anthropic.com` on port 443 or your forward proxy |
| `cert-renew` | DNS and the Kubernetes API server |

Of these two, only `setup` needs `api.anthropic.com`, and if you use a forward proxy you can allow that instead. The chart's own policy, `networkPolicy.egress.enabled: true`, concerns the tunnel pods' egress, so these rules are an addition to it.